A special education co-teacher has just received a leveled version of a social studies lesson and isn't sure what else she could ask for. Generic suggestions would not help her much.

On the first output turn, Anthropic's k12-lesson-differentiation skill, in the anthropics/k12-teacher-skills repository, has Claude offer 3–4 iteration options in chat. Each is one short line and specific to the lesson at hand. The skill's examples are a tiered ELD layer with WIDA-banded sentence supports, IEP-goal-specific scaffolds for a named goal area, a fourth intervention tier below the prerequisite, and tightening scope to the exit ticket only. One option is fixed: it must be the FA follow-up prompt from the subject reference, the file Claude read for the lesson's subject, such as `references/math.md` or `references/ela.md`. These options come after the learner-variability statement and before the satisfaction ask.